A business owner who wants to know which customers owe money, or whether payroll can be covered, can check that in Claude. The same owner can manage bills and pull the profit and loss or cash flow. These uses come with the new Intuit QuickBooks plugin, as described in the December 7, 2026 Claude changelog.